Consider a Claude Enterprise member who was given an individual spend limit for a project that has now ended. Removing that per-user override puts the member back on any seat-tier, group, or organization default they inherit. The admin needs the override's `spl_` ID and an Enterprise Admin API key with the `write:spend_limits` scope. The Enterprise-only Spend Limits API does this with `DELETE /v1/organizations/spend_limits/{spend_limit_id}`, which cannot delete rows at the seat-tier, group, or organization level. In the Python SDK:

```python
import anthropic

client = anthropic.Anthropic()
removed = client.beta.organization.spend_limits.delete(
    "spl_01AbCdEfGhIjKlMnOpQrSt"
)
print(f"id: {removed.id}")
```